Reliability decided which model the AWS consultancy Caylent would deploy for customers, since its team judged inconsistent outputs to be expensive in production. The comparison covered frontier models and fine-tuned open-source models, scored on security, enterprise suitability and task performance, and it left out anything not offered on Amazon Bedrock because the work runs through Bedrock in each customer's AWS environment. Caylent found that Claude did best at following instructions, generating code across database dialects and reasoning over long contexts, and it chose Claude for Caylent Accelerate.